Lucía notices that a teammate asked Claude in Slack to draft a conference budget, then left for a flight. The request omits last week's catering quotes. She assumes she must wait for him to land or start a second request from scratch.

Neither is needed with Claude Tag, Claude working inside Slack channels. Anyone in the channel can steer a running session, the working run bound to a thread, not just the person who started it. Lucía replies in her teammate's thread, and she does not need to mention `@Claude` again:

```
fold in the catering quotes from last week's thread too
```

The session folds her instruction into the work already in progress. The same kind of reply lets a colleague add context, redirect the approach, or pick up the result later, so the thread is hers to continue.